**The progress updates on screen are one-liners. So I'm billed for roughly one line each, right?**

That estimate can come out low. Progress updates, the notes that supported models such as Claude Opus 5.6 write between tool calls, are charged as output tokens at their full length. The text that your app receives with `thinking.display` set to `"updates"` (a Messages API beta that needs `thinking-display-updates-2026-08-18`) is a summary of the note, so counting the visible words doesn't give you the billed amount.

Display has no bearing on the charge either. By default the block for an update comes back empty, and the update is still billed as output tokens in full. Showing the notes in a status line and hiding them cost the same.